A Claude API response arrives with `stop_reason: "tool_use"`, a `container` ID, and a `tool_use` block, perhaps for `query_database`, whose `caller` points to a code execution run. These signs mean that code Claude wrote is paused in its container, waiting on your tool. The code can't finish until you send back the result. This pause and resume exchange is how programmatic tool calling hands tool calls to your application.